`/v1/messages` with `display: "titles"` is the endpoint and setting to which the data-handling terms for thinking titles apply. Thinking titles are a Claude Messages API beta, requiring the `thinking-display-titles-2026-12-01` header, in which short status lines stream as Claude thinks. For these requests, zero data retention (ZDR) is marked eligible, with restrictions applying to Covered Models, and HIPAA is marked not eligible.